Before launch, a startup founder wants the least expensive setup for her claims-handling agent that still decides every test case correctly. So far she has been choosing settings by instinct.

A sweep over model and effort on the Claude API answers this: run each combination against the same test cases and take the cheapest that meets the bar. In the saved run of the Claude Cookbook notebook "Cost Optimization on the Claude API" (August 9, 2026, Python SDK), that was Sonnet at medium effort (`output_config={"effort": "medium"}`) with auto caching, meaning automatic prompt caching that reuses tokens on later turns. It passed 10/10 insurance claims at about $0.05 per task, $494 to $500 per 10,000 tasks, against $2,906 for uncached Opus at high effort.

Agent loops are nondeterministic, so her results may differ. She should run enough trials that adjacent configurations stop trading places between runs.